The cost margin is the second adoption gate in an eval-driven Claude cost-reduction search. A candidate change passes only when it is strictly cheaper than the incumbent configuration beyond a margin registered ahead of time. Cost is measured at the stated pricing basis, which specifies the price sheet, whether figures are cache-adjusted, and whether promo or standard prices apply. A saving that stays inside the margin does not pass.